**"The agent must never pay" setup**

This is one of three configurations Anthropic describes for Claude agents that work with payments and carry the "Payments, account numbers, and financial records" system prompt block. It has two parts. First, the agent gets a tool that requests or queues a payment, which a person later releases. Second, the agent is given no tool that can move money. With this tool set, Claude can take a payment as far as the request, and the release stays with a human.